**Q: I'm new to Claude Code and keep reading about subagents and dynamic workflows. Should I be using one of those for everything, since more agents must be better?**

Most tasks need neither. A single agent is the right choice when the job fits in one context window and doesn't call for independent verification, and that describes the majority of work.

The other two options answer specific needs. Subagents suit a task that wants a few specialized workers while a lead agent adjusts the plan. A dynamic workflow, where Claude writes a JavaScript script to coordinate many agents, suits work that outgrows one context window, needs unskippable verification or will be repeated. Running many subagents in a workflow also uses substantially more tokens.